Someone asks a board game publisher's Claude rules helper how trading works in one title, and the request carries the rulebooks for the whole catalog. The developer would like each question to travel with only the passages that matter, without writing selection rules game by game.

Embedding models fit this goal. An embedding model, such as one from Voyage AI by MongoDB, converts information into vector representations. With the rulebooks in that form, the application dynamically retrieves what is relevant to the current query and sends it to Claude, instead of including all possible context in every prompt.

The result is a more scalable and responsive chatbot, and the technique is part of Retrieval Augmented Generation (RAG). One limit applies: for real-time information, such as a customer's account balance, embedding-based retrieval is not sufficient, and tool use is the fit.